**No-demand idle time in the OEE reference**

The OEE reference in Claude for Manufacturing's `daily-production-report` skill addresses a machine that sat idle because there was nothing to run. It calls this situation real, common and not a maintenance problem. Whether such no-demand time is excluded from planned production time, the denominator of availability, is the plant's own definitional choice and is captured at onboarding. The skill tells Claude not to make that decision while producing the report.